**Q: I'm new to this. I assumed the Bitrise MCP Server just lets an AI assistant look at my Bitrise account, like a read-only view. Is that right?**

No, its access is described as much broader than viewing. The Claude marketplace listing says that the Bitrise MCP Server "gives AI assistants secure, full access to the Bitrise mobile CI/CD platform." CI/CD stands for continuous integration and continuous delivery. The listing's stated aim is that you manage the entire mobile delivery pipeline conversationally, meaning by talking to the assistant.

The tool names point the same way. Several of them denote actions that change things, such as `create_connected_app`, `abort_build`, and `delete_app`. The description "secure, full access" is the listing's own claim.